The quickest debug hook in a chess-coaching app is a single line that prints the session's list of turn objects. The printouts look stable from move to move, yet Claude Opus 5.5 still loses its earlier analysis.

The printout was taken at the wrong level. Claude Opus 5.5 has preserved thinking, where a `thinking` block's `signature` records the conversation that produced it and the Claude API recomputes that record from what it is sent. A lossy round trip through an app's own message types counts as an edit. Dumping those same objects hides precisely that re-serialization, since the change happens while converting to and from them.

Diagnosis needs the JSON as it went over the wire. The developer should record each request body at the HTTP layer, through an SDK hook, a logging transport or a proxy, and compare those bodies.